**How does Claude Tag get access to things like our CRM or tracker, and how can I tell what it's able to reach in a given channel?**

An admin connects the tool to a channel. That could be your codebase, CRM, data warehouse, or tracker. After that, Claude Tag can both read from the tool and act in it, all from the same thread where you made the request.

To check what's available at any time, ask Claude in the channel:

```
@Claude what tools can you use in this channel?
```

Claude combines those tools with the channel's past work, so it handles tasks with an understanding of your channel and not as a generic assistant.